**Q: Which sign-in methods does my mail server need to have on for self-hosted Claude Managed Agents to send through it?**

`PLAIN` or `LOGIN`. When the mail server offers neither, the self-hosted Managed Agents server logs this message, and the `check-mail` command shows it too:

```text
the server offers no sign-in form this sender can use
```

The fix belongs on the mail server: turn on `PLAIN` or `LOGIN` sign-in there, then restart the Managed Agents server. Editing your credentials is the fix for a different message. `the server answered 535` is the one that calls for correcting `mail.username` or the password.